A Claude model that is highly specialized for your legal summarization tasks develops over repeated rounds rather than a single training run. After the first round, Claude keeps producing summaries, and some of them may still fall short. Each such case can join the training dataset as a new example, which creates a continuous feedback loop that sharpens the model with time. This ongoing cycle is the "improve iteratively" step of fine-tuning, the retraining of Claude on custom data that is limited to Amazon Bedrock for now.